`SDKERR_NORECORDINGINPROCESS` (9) in the Zoom Windows Meeting SDK means that no recording is in progress. The Zoom plugin's troubleshooting guide lists further global codes about recording, media and devices. `SDKERR_TRANSCODER_NOFOUND` (10) reports a transcoder module that is not found, and `SDKERR_VIDEO_NOTREADY` (11) a video service that is not ready. `SDKERR_NO_AUDIODEVICE_ISFOUND` (16) and `SDKERR_NO_VIDEODEVICE_ISFOUND` (17) report that no audio or no video device is found. `SDKERR_HARDWARE_NOT_MEET_FOR_VB` (27) marks a computer below the minimum requirements for virtual background, and `SDKERR_NEED_USER_CONFIRM_RECORD_DISCLAIMER` (28) a recording disclaimer that needs to be processed.